**Skipping ahead to an MCP server recommendation**

A developer can go straight to a recommendation for a Model Context Protocol (MCP) server by stating five things in the first message: the connection target (cloud API, local process, filesystem, hardware), the audience (the developer alone, a team, or any installer), the action surface size (a few operations versus a large API), the interaction style (plain text, structured input through elicitation, or rich UI widgets), and upstream auth (API keys, OAuth 2.0, or none). Otherwise the agent asks about them before writing code, in the short discovery phase of `build-mcp-server`, the entry skill of the `mcp-server-dev` plugin.